Advisors who need to analyze portfolios, spot drift and tax exposure, and produce rebalancing recommendations at scale are the audience for one of Anthropic's Cowork plugins. Anthropic introduced it in the "Cowork and plugins for finance" announcement as one of four plugins that serve specific finance functions with Claude. Its name is the wealth management plugin.